Sign mode is the part of the PDF Tools plugin, listed in the Claude marketplace, that works with signature and date zones on a PDF. It detects signature, initials, printed-name and date zones and gives them visible coordinates that Claude can reason from. Users draw a signature or reuse a saved local one, then place signatures, dates or other text on detected or custom zones. If the automatic detector is not enough, a region can be inspected, previewed and turned into a typed signing zone.